A platform developer at a retail chain has written a script to pull Claude usage figures for a weekly report, but he has no credential to call the API with. He asks his manager, who isn't sure who can issue one.

For the Claude Enterprise Analytics API, the key comes from the organization's Primary Owner. The Primary Owner goes to Organization settings > API and creates a key with the `read:analytics` scope. A scope defines what a key is permitted to access, and this is the one the Analytics API uses.

So the developer's next step is to ask the Primary Owner for a `read:analytics` key. With it, his script can pull ranked users by tokens or dollars spent, along with usage and cost trends.